**Any field types or constraints to avoid in a Java class I plan to register as a Claude tool?**

*Designing parameters now. One of them would naturally be a `Map`, and I want a default value on another.*

Both would trip the Anthropic Java SDK's local validation. When you hand a class to `addTool()` on the builder of the beta `MessageCreateParams`, the SDK derives a JSON schema from it and checks that schema by default. Anything the check disallows produces an `IllegalArgumentException`. Examples include a `Map` field and the schema keywords `minimum`, `pattern` and `default`.

This local check is close to the subset of JSON Schema that the Claude API supports, but the two are not identical, and the rejection of `pattern` and `default` is an example of the difference. To let the API judge a particular tool, add `JsonSchemaLocalValidation.NO` as the second argument to `addTool()`.